An administrator filling in the **Microsoft 365** card on the Claude for Government Config page finds eight Microsoft Graph permissions already selected under **Access**. Two concern mail (`Mail.Read`, `Mail.Read.Shared`), two concern calendars (`Calendars.Read`, `Calendars.Read.Shared`), and the remaining four are `Files.Read.All`, `Sites.Read.All`, `Chat.Read`, and `OnlineMeetings.Read`. Together they are the Default permissions of the Microsoft 365 connector for Claude Desktop.